**Four Mistaken Beliefs About Late-Stage Eval Tuning**

Teams that use the `/claude-api hillclimb` workflow raise a Claude-powered app's score on a fixed eval one change at a time. The thing they edit is called the artifact. Four assumptions that seem harmless in early rounds cause wasted rounds later.

*"If the score is flat, the edits weren't good enough yet."* Early on, most failures are missing content. After those easy gaps are filled, what remains increasingly comes from the grader, the harness, the artifact's structure or variance, and no content edit reaches them. Two or three rounds in a row in which sensible changes leave the test score inside the noise band mean that content iteration should pause for a round of sorting failures by cause.

*"The model missed a fact, so the fact must be written down."* Look in the artifact first. A model that never had the fact, and is seen guessing or searching, has hit an artifact gap, and new content fixes it. A model that failed to reach content already present has hit a structural problem, which calls for reorganizing.

*"A zero means the model got it wrong."* Some harnesses assign a score to an infrastructure failure instead of raising an error. Exhausted retries, stall ceilings and empty outputs in the transcript give these cases away. Settle how such zeros are handled before comparing any scores.

*"Every failure belongs in some category."* A case can match none of the five buckets (artifact gap, grader disagreement, harness/infra, structural, variance). Leave it unclassified and offer to change the target, because the artifact may not be what limits that slice.